When a tool integration misbehaves and you suspect that your program sends Claude something different from what you intended, look at the actual JSON. The same habit serves anyone who talks to the Claude API directly, without an SDK in between. In both cases the material to study is the set of raw bodies of the Messages API tool loop: the request that asks the question, the response with the tool call, the request with the tool's result, and the final response.